**`deno run` for one-off commands in Agent Skills**

`deno run` ships with Deno and runs scripts directly from URLs or specifiers. An Agent Skill can place it in the `SKILL.md` instruction file as a one-off command, which calls an existing package with no bundled script. Filesystem or network access requires permission flags such as `--allow-read`. A `--` marks where Deno's own flags end and the tool's flags begin.

```bash
deno run npm:create-vite@6 my-app
deno run --allow-read npm:eslint@9 -- --fix .
```